The opening turn of a conversation that opts in to Claude API cache diagnostics sends `"previous_message_id": null` and has no earlier request to be measured against. Its response looks, in this respect, the same as one whose request matched the previous request up to the last cache breakpoint, and the same as one whose request carried no `diagnostics` object. In each of the three situations the response `Message` has its `diagnostics` field set to `null`.